**Can I set a 30-minute TTL on advisor caching?**

*Want `"ttl": "30m"` in the `caching` field of the Claude API advisor tool. Fine?*

No. In the advisor tool (beta), `ttl` is either `"5m"` or `"1h"`, and `"5m"` is the default. If five minutes is too short for your conversations, choose the one-hour value:

```json
{
  "type": "advisor_20260301",
  "name": "advisor",
  "model": "claude-opus-5-5",
  "caching": {"type": "ephemeral", "ttl": "1h"}
}
```

The `caching` field applies to the prompt of the advisor, the stronger model that guides the request's executor model. Every advisor call writes a cache entry at the TTL you chose, so that later calls in the conversation read the stable prefix. Without a `caching` field, the advisor prompt is not cached at all.